`anthropic.BetaAgentNewParams`, the Go SDK's beta parameters for creating a Claude Managed Agents agent, wires in an MCP server through two fields that refer to each other. `MCPServers` holds the declaration, with a `Name` and a `URL`. `Tools` holds an `OfMCPToolset` entry whose `MCPServerName` repeats that name, here `github`. Neither piece includes authentication, which belongs in a vault.

```go
params := anthropic.BetaAgentNewParams{
    Name:  "GitHub Assistant",
    Model: anthropic.BetaManagedAgentsModelConfigParams{ID: "claude-opus-5-6"},
    MCPServers: []anthropic.BetaManagedAgentsURLMCPServerParams{{
        Name: "github",
        URL:  "https://api.githubcopilot.com/mcp/",
    }},
    Tools: []anthropic.BetaAgentNewParamsToolUnion{
        {OfMCPToolset: &anthropic.BetaManagedAgentsMCPToolsetParams{MCPServerName: "github"}},
    },
}
```